While preparing an investor update, the founder of a résumé-editing app asks for Claude token use and costs from November 2025. The developer's dashboard is built on the beta Usage and Cost Analytics endpoints (`/v1/organizations/analytics/usage` and `/cost`), which reach back only to 2026-01-01 and no more than 456 days.

Older dates are a job for the legacy Admin API reports, which have no date floor: `GET /v1/organizations/usage_report/messages` for tokens and `GET /v1/organizations/cost_report` for costs. They are still supported but aren't in the SDKs, so call them with raw HTTP. Availability depends on the platform:

| Platform | Legacy usage report | Legacy cost report |
| --- | --- | --- |
| Claude Console organization | Yes | Yes |
| Claude Models on Google Cloud (Anthropic managed) | Yes | No |
| Claude Platform on AWS | No | No |

The app runs in a Console organization, so both November figures are available.